**Our support bot begins on Claude Sonnet 5.5 and escalates hard tickets to a different model. Where can we escalate without throwing away its reasoning?**

You have five choices: Claude Opus 5.5, Claude Fable 5.2, Claude Mythos 5.2, Claude Opus 5.6 and Claude Sonnet 5.6. Besides Claude Sonnet 5.5 itself, those are the only models that read its `thinking` blocks, the saved reasoning that you replay with the history. Claude Fable 5.1 is not among them. Any move off that list makes the Claude API drop the blocks for that request with the reason `model_binding_mismatch`, while still returning 200. That includes moves you didn't code yourself, such as a server-side fallback to Claude Sonnet 5.